A seventh-grade science teacher needs a short reading passage about the creek behind her school. She has searched for twenty minutes and found nothing, because nobody has written one. She wonders whether an AI chat would just run the same search and come back empty.

What fits her need is generative AI. Claude Academy's AI Fluency for K-12 Educators course defines it as AI that creates new content, including text, images and code, instead of only retrieving or analyzing data that already exists. A search can return only what has been written, while generative AI produces a passage that did not exist before the request. The teacher can describe the creek and her grade level and ask for a draft. The course also lists hallucinations among the current limitations of generative AI, so she should check the passage's facts before handing it out.